A marine biologist who runs a university lab has noticed that only two of her students use an AI model in their work, and she would like the whole group to have the same access. She wants to know whether Anthropic has any arrangement meant for research groups like hers.

Anthropic announced one on Aug 27, 2026: the Claude Team plan for scientists. The announcement said Anthropic was opening 10,000 seats for one year, some free and some discounted, so that a person who runs a lab can put Claude in front of the entire team. A seat is one person's place on the plan. The biologist should note both limits in the offer: the total is 10,000 seats, and the term is one year. The seats go to verified labs.